If a support team wants every new escalation triaged even when nobody remembers to tag Claude, the channel setting to switch on is proactive replies in Claude Tag. That setting is one part of the arrangement. The team also links its ticketing tool and assigns escalation triage to Claude Tag as a standing responsibility, a job Claude keeps doing in that channel. Once the tool connection, the standing responsibility and proactive replies are all set, untagged escalations get triaged as they come in.